**Client control over a run: three restrictions**

Client control of a workflow run in Claude Managed Agents (beta) is narrow. First, none of the events a client sends ends the run, although archiving the session can. Second, a thread belonging to the run can't be stopped by its ID. Third, such a thread can't be archived by the client while the run is open. To halt one of these agent-written programs, send a `user.message` asking the agent to stop its runs.